**XML credential tags for computer use logins**

XML tags such as `<robot_credentials>` are the way to hand Claude a username and password when the Claude API computer use tool, which controls a desktop by screenshot, mouse and keyboard, has to sign in somewhere. The credentials go in the prompt, wrapped in the tags:

```xml
<robot_credentials>
username and password go here
</robot_credentials>
```

There is a cost. Running computer use inside applications that require login raises the risk of bad outcomes caused by prompt injection. Read Anthropic's guidance on mitigating jailbreaks and prompt injections before you supply any login details.